HTTP 429 Too Many Requests comes back from the Claude Enterprise Spend Limits API when an organization goes over 60 requests per minute. The limit is counted per organization, and it is one limit rather than one for each route. All eight endpoints draw on it: the four that read, set or clear spend limits and the four that list, retrieve, approve or deny increase requests.